For months, a developer of an interactive fiction game has kept bookkeeping code that remembers which stored chunks of story background to reuse on each call to Claude. It is fiddly, and she would like to stop maintaining it.

Anthropic's March 13, 2025 update to prompt caching, the feature that stores and reuses context between API calls, simplified this for Claude 3.7 Sonnet. When a developer sets a cache breakpoint, Claude 3.7 Sonnet automatically reads from the longest previously cached prefix. Developers no longer need to manually track and specify which cached segments to use, because the most relevant cached content is identified and used automatically. Anthropic said this reduces the developer's workload and also frees up more tokens. At announcement, the feature was available on the Anthropic API and Google Cloud's Vertex AI.